**Q: New to Claude Approvals here. I merged `.claude/classifiers/change_risk/def.yml` and opened a PR, and nothing ran. Doesn't it pick up the folder automatically?**

Defining the classifier isn't enough. In Claude Approvals, in public beta for Team and Enterprise plans, a custom classifier gets a `repo/` name, here `repo/change_risk`, and it runs on a pull request only if a matching rule names it. The name can appear in four places: the rule's `if`, an override's `if`, a `reuse` condition, or `advisory`. This override in `.claude/approvals.yml` is one example:

```yaml
override:
  - { if: "repo/change_risk = low", verdict: { claude: comments, seats: 1 } }
```

Check also where the pull request came from. On a pull request from a fork, `repo/` classifiers don't start before a maintainer vouches for the commit.